**`summarize_ceo_weekly_updates`** is an example action template in version 2 of the actions design for the email-agent demo, found in the `anthropics/claude-agent-sdk-demos` repository. An action is an operation that a user triggers with one click in the chat interface. This TypeScript template lives in `agent/custom_scripts/actions/summarize-weekly-updates-from-ceo.ts` and produces a concise summary of the CEO's weekly update emails, concentrating on key initiatives and decisions.

```typescript
export const config: ActionTemplate = {
  id: "summarize_ceo_weekly_updates",
  name: "Summarize CEO Weekly Updates",
  description: "Generate a concise summary of the CEO's weekly update emails focusing on key initiatives and decisions",
  icon: "📊",
  // parameterSchema follows
};
```